`ContentBlock`, the enum for blocks in a Claude API response's `message.content`, is open to growth: the API can add variants. For that reason, the beta Rust SDK requires a catch-all arm such as `_ => {}` in every `match` on it, whichever variants the other arms handle.

```rust
use anthropic::types::messages::ContentBlock;

for block in &message.content {
    match block {
        ContentBlock::Text(block) => println!("{}", block.text),
        _ => {}
    }
}
```